# How to Run a Fast First Pass with the claude-for-legal M&A Diligence Columns

The tabular-review skill of the corporate-legal plugin, in Anthropic's claude-for-legal repository, provides a default column set for buy-side contract review called "M&A Diligence — Standard". These steps apply when the initial screen is under time pressure.

**Step 1: Cut to six columns.** Keep `counterparty`, `effective_date`, `term`, `change_of_control`, `assignment` and `termination_for_convenience`. According to the skill's column reference, these 6 columns answer 80% of the early deal questions.

**Step 2: Run those six first.** Three of them are `classify` columns, which sort each contract into a fixed list of options:

```yaml
    - id: termination_for_convenience
      label: "Termination for Convenience"
      type: classify
      options: [none, either_party, target_only, counterparty_only]
      prompt: "Can either party terminate without cause? Who?"

    - id: change_of_control
      label: "Change of Control"
      type: classify
      options: [silent, consent_required, consent_not_unreasonably_withheld, automatic_termination, notice_only, counterparty_right_to_terminate]
      prompt: "Does the agreement address a change of control of the target? What triggers and what happens?"

    - id: assignment
      label: "Assignment"
      type: classify
      options: [silent, consent_required, consent_not_unreasonably_withheld, freely_assignable, assignable_to_affiliates, non_assignable]
      prompt: "Can the target assign this agreement? What restrictions apply?"
```

The first records who, if anyone, may end the agreement without cause. The second covers the trigger and consequence of a change of control of the target, the company being acquired. The third records whether the target may assign the contract and under which restrictions.

**Step 3: Expand after prioritization.** Once the deal team has set its priorities, widen the schema. One standard column outside the six is `auto_renewal`, which asks whether the agreement renews automatically and on what cycle, with the options `none`, `annual`, `fixed_period` and `evergreen`.